Store the page, then move the cursor: that order governs bulk collection of older activities from `/v1/compliance/activities` in Anthropic's Compliance API. The first request uses a previously saved cursor, or no `after_id` at all on a fresh start. Each later request sends `after_id=<last_id>`, and iteration ends when `has_more` is `false`. The final `last_id` is saved last, once all pages it covers are in storage. This pattern is the production backfill loop for the Activity Feed.